**Q: What does an MCP `tasks/list` call give back? I need the shape for my parser.**

In SEP-1686 (Tasks), the Model Context Protocol proposal created 2025-10-20, the response holds a `tasks` array and an optional pagination cursor:

```typescript
{
  tasks: Array<{
    taskId: string;
    status: TaskStatus;
    keepAlive: number | null;
    pollFrequency?: number;
    error?: string;
  }>;
  nextCursor?: string;
}
```

`taskId` identifies the task and `status` is its current state. `keepAlive` is the retention duration in milliseconds, with `null` meaning unlimited. `pollFrequency` is a suggested polling interval in milliseconds, and `error` carries a message if the status is `failed`. When `nextCursor` is absent, there are no more results.

SEP-1686 is a historical record of the experimental tasks feature in the `2025-11-25` specification, and later protocol changes are not reflected in it.